`Needs input` is one of the groups in agent view, the research-preview Claude Code screen that lists background sessions. In v2.1.216 it gained a new case: running `/install-github-app` or the `/mcp` settings list in a background session while nobody was attached placed the session in that group, with a row naming the command. Attaching to the session, which means entering its full conversation, and running the command again continued it. From v2.1.208 through v2.1.215, Claude Code refused both commands outright in that state.